# Decision guide: where to look when an MCP request fails in the Inspector

The modern MCP era, which begins with the 2026-07-28 revision, brings standardized `Mcp-*` HTTP headers and a richer JSON-RPC error taxonomy (SEP-2243 and SEP-2575). The MCP Inspector spreads the details across its two monitoring tabs and its error panels.

**Choose the Network tab** for questions about HTTP, such as the status that the server returned. It highlights mirrored `Mcp-*` headers and decodes sentinel values.

**Choose the Protocol tab** for questions about JSON-RPC. Each spec error is rendered distinctly there. An unsupported version, for example, appears as `-32022` UnsupportedProtocolVersion along with the versions that the server does support.

**Read the error panel** when a `tools/call` is rejected with `-32602`, on either the legacy or the modern era. If the message names a tool that the server does not list, the panel says "Unknown Tool". Any other `-32602` gets "Invalid Parameters". The code alone cannot separate the two cases, so the Inspector inspects the message text. Codes other than `-32602` get neither panel and render as a generic failure.

To see each modern error class, run the Inspector's test server from `test-servers/configs/modern-network-http.json`. Each of its four tools returns a real HTTP status together with a JSON-RPC error body:

| Code | HTTP | Meaning | Tool that triggers it |
| - | - | - | - |
| `-32020` | `400` | A required mirrored header was missing or wrong | `trigger_header_mismatch` |
| `-32021` | `400` | The request omitted a client capability that the server requires | `trigger_missing_capability` |
| `-32022` | `400` | Unsupported version, with supported versions in `data.supported` | `trigger_unsupported_version` |
| `-32601` | `404` | Method not found | `trigger_method_not_found` |